A trial coordinator reads "no family history of X" and "for DVT prophylaxis" in a note and fears software would log both as the patient's diagnoses. The worker rules of clinical-note-extract, a skill in Anthropic's experimental Claude for Healthcare plugin, cover such wording using three axes: `presence`, `temporality` and `experiencer`. Negation sets `presence: absent`. The phrase "no family history of X" is encoded as `absent` plus `family_member`, a combination that a flat enum (a single list of labels) cannot represent. An indication such as "for DVT prophylaxis" gets `temporality: hypothetical`. Two further behaviors matter to her: a drug class that the note doesn't state is not emitted, and notes concatenated together are refused. The plugin is not validated for clinical use.